An internal expense-report assistant, built in PHP, overrides request headers on its Claude calls. Most overrides take effect. A custom `Authorization` value does not, and the app's client obtains its token through Workload Identity Federation.

In the Anthropic PHP SDK, the `extraHeaders` request option normally wins: its value replaces the matching header, even a header that the SDK would set by default.

```php
use Anthropic\RequestOptions;

$options = RequestOptions::with(extraHeaders: ['my-header' => 'value']);
```

The object is passed as `requestOptions: $options` on a call such as `$client->messages->create()`.

A few headers do not follow that rule, and `Authorization` is one example. When the client's token comes from a CLI sign-in or from Workload Identity Federation, the SDK sets `Authorization` itself. The expense app falls under that condition, so the developer should remove the `Authorization` override and leave that header to the SDK.